Rows vanish from the planning sheet whenever a birdwatching app's developer decides that a Claude model and effort combination looks too expensive to test. Later eval runs on the Claude API then produced real token counts that differed from the early estimates, and the deleted rows may have deserved a run.

In the model × effort cost walk, pruning is calibrated deferral, not deletion. A cell, meaning a model tier at an effort level, is pruned when its projected cost isn't below c*, the cost of the incumbent that passed the quality floor. That cell stays on the list as deferred and is re-admitted if the projections recalibrate. The developer should mark such rows as deferred, then recompute their projections from each tier's token prices and a measured token profile at the matching effort level as better measurements arrive.